**I assumed the Anthropic Ruby SDK switches on compaction support as soon as I call `compact_before_next_turn`. Is that right?**

No, you have to opt in yourself. The beta tool runner does not add the beta for you, so pass `betas: ["compact-2026-09-04"]` when you create it with `client.beta.messages.tool_runner`.

The `compact-2026-09-04` beta puts the timing of compaction in your hands. A request carrying the `compaction` param returns a single `compaction` block, and that block then takes the place of the messages it summarizes. Inside a tool runner you don't build that request by hand: calling `#compact_before_next_turn` makes the runner send it and swap in the result.